A substitute picks up a math lesson and dreads a familiar problem: the plan describes five problems about apples, while the worksheet prints six about oranges.

The output contract of Anthropic's `k12-lesson-plan-creation` skill is written to prevent that mismatch. Anything that appears in more than one document is worded once and reused identically, so the documents cannot drift apart. The rule covers a problem, a source, the exit ticket, vocabulary, look-fors and the numbers of a context.

The student pages must carry exactly the tasks the plan describes, with the same count, the same numbers and contexts, and the same reading level and cognitive load. The exit ticket that students see is word for word the one in the lesson plan and on the observation template. The stated reason is that a teacher trusts the package because every part agrees with every other part.